A user whose link to an OAuth app was ended yesterday can sign in again today through Sign in with Claude (beta), arriving with the same `sub` value in the ID token claims as before. Turning the person away is the app's job, done by blocking that `sub` in the app itself. The return is possible because unlinking a sign-in connection neither blocks the user nor changes their `sub`.